**Controlling which sites a Managed Agent can reach**

A developer who wants an agent's searches and page fetches kept to certain websites configures this on the agent toolset. The place is the `configs` array inside the tool of type `agent_toolset_20260401`, where the entries named `web_search` and `web_fetch` each accept a list of domains. Claude Managed Agents uses the `managed-agents-2026-04-01` beta header. In Python, a toolset that restricts both tools looks like this:

```python
tools = [{
    "type": "agent_toolset_20260401",
    "configs": [
        {"name": "web_search", "allowed_domains": ["docs.example.com"]},
        {"name": "web_fetch", "blocked_domains": ["ads.example.com"]},
    ],
}]
```